**Q: Okay, so I've cut my report into pieces, and now I'm a bit lost. How is a program supposed to tell which piece is about the same thing as a question? It's all just words!**

You turn the words into numbers. Step two of the RAG (retrieval-augmented generation) flow in Claude Academy's "Claude with Google Cloud's Vertex AI" course converts each text chunk into an embedding, a numerical representation that captures the chunk's semantic meaning. The course's Python code passes all the chunks to its `generate_embedding` function:

```python
embeddings = generate_embedding(chunks)
```

Once text is in this form, different pieces of it can be compared mathematically. A user's question later gets its own embedding, and the search finds the chunks whose embeddings are closest to it.